**Q: We configured five company announcements for Claude Code. A colleague using the desktop app says she only ever sees one at a time. Bug?**

That is the expected behavior. In a local Code tab session with Claude Desktop v5.1231.0 or later, `companyAnnouncements` shows a user one announcement, picked at random. It appears the first time they open the Code tab after starting the app.

The announcements come from the managed source that applies on that user's computer, so check that source if the text she sees isn't what you expect. The key still applies in the terminal as well, and you can leave it set for both.